**Decision guide: where does a change to anthropic-sdk-typescript go?**

The repository for the Anthropic TypeScript SDK (`@anthropic-ai/sdk`) mixes generated and hand-written code. These questions, drawn from its CLAUDE.md, place a change.

**Is the file under `src/lib/`, `src/helpers/`, `src/tools/` or `examples/`?** Then it is hand-written, and the generator never touches it.

**Is it in `src/resources/beta/messages/messages.ts`?** Three methods there are hand-written: `stream()`, `parse()` and `toolRunner()`.

**Is it inside `packages/`?** The generator writes each package's `src/`, its `package.json`, its build files and most of its tests.

**Is it an edit to CLAUDE.md itself?** A rule about the repository's hand-written code goes under the heading "This repository's own rules". The generator writes the rest of the file, so any other change to it belongs in the generator.

**Should the behavior apply to several ways of calling the API?** Cross-cutting behavior goes in middleware or in request options. CLAUDE.md rules out `xWithY` method variants for this purpose, so that `create`, `stream` and `toolRunner` all get the behavior.

**Is it a helper?** A GA helper stays in `src/helpers/`. A beta helper goes in `src/helpers/beta/` and takes the `beta` prefix, following `betaZodTool` and `betaTool`. Its `helpers/beta/<name>` subpath must map to the flat file `src/helpers/beta/<name>.ts`, as a directory is not resolved by the wildcard export.

**Does the helper make requests?** It then accepts `requestOptions`, and its requests are tagged with `helperHeader(...)`, defined in `src/internal/stainless-helper-header.ts`.